**Why slow callbacks can hold up new async requests in Java**

Starting an async request, handling its response and running a chained callback might look like unrelated jobs, but an Anthropic Java SDK client gives them to the same set of threads. By default that set tops out at 64. When blocking `thenApply` callbacks fill every one, further work is executed by the thread that submitted it, so the caller or an HTTP client thread may end up blocked. This per-client set of threads is called the completion executor.